**Labeling organizations by kind in a report**

Suppose a dashboard groups organizations as Console, Enterprise, Team, or other. The mapping from the Claude Compliance API runs as follows: Console is `claude_platform`, claude.ai Enterprise is `claude_enterprise`, and claude.ai Team is `claude_team`. The "other" bucket takes `null`, which any remaining kind of organization receives, and it should also take strings the code has never seen, because Anthropic may introduce new ones. All of these values come from `organization_type` on List organizations records.